# A whiteboard conversation about scanning a repository

Two engineers are planning an agent on Claude Managed Agents (beta) that must inspect 120 modules and summarize what it finds. They are using the `multiagent_20261001` type, which Amazon Bedrock does not accept.

**Mira:** My first idea is a roster, meaning the agents in `subagents.predefined_agents` that our agent delegates to. One delegation per module.

**Tom:** A session holds 25 child threads at once. With 120 pieces, a roster has to work in batches. Anything larger than those 25 threads calls for a dynamic workflow run.

**Mira:** Remind me what that is.

**Tom:** The agent writes a workflow, a program that runs many agents in phases and combines their results, and the server executes it in the background. It fits work with many pieces, parallel work, or a long task you want finished sooner.

**Mira:** Then what is the roster for?

**Tom:** Well-scoped handoffs. Think of a cheaper worker, or a specialist with its own system prompt and tools, such as an agent that only writes the release notes. We can have both on the same agent.

**Mira:** I liked the roster because I could watch it. Each agent gets a session thread that I can list and stream.

**Tom:** You keep visibility with a run. You follow it by its phases, and each of its threads can be read.

**Mira:** And the cost?

**Tom:** Every agent in the run uses tokens, so we set a session budget.